**The Teable Plugin for Claude: An Overview**

Teable is a plugin in the Claude marketplace that lets people work with their Teable projects from Claude. The developer named on its listing is Teable itself. The marketplace files the plugin under two categories, Code and Databases, and shows its developer tier as Verified. That tier concerns who the developer is: verified plugins come from developers whose identity Anthropic has verified.

The plugin's abilities cover five areas. The first is looking at structure, since a user can browse a project's tables and fields. The second is handling records, which can be queried, created, updated and deleted. Third comes SQL, which the plugin runs in read-only form. The fourth area is the rest of the Teable API, which the plugin can also reach. Finally, users can build Teable apps locally with the `teable` CLI, a command-line interface.

Three parts are included in the plugin. One, named simply Teable, is a connection to mcp.teable.ai. The other two are called teable-app-builder and teable-assistant-ops, and both do their work through the `teable` CLI.

The difference between record operations and SQL is worth keeping straight. Creating, updating and deleting records are listed among the things a user can do from Claude, while the SQL capability is described as read-only.